Pushwoosh ManyMoney, a Claude marketplace plugin that links an AI client to a Pushwoosh project, includes several connection tools. Among them are `connect_legacy_email_template`, `connect_meta_ad_accounts`, `connect_meta_integration` and `connect_stripe_integration`. Two of the four names refer to Meta, one refers to Stripe, and one refers to a legacy email template.